Marco automates back-office chores and wants Claude to operate a desktop app from start to finish without a hand-written request loop. His first script worked but left the remote session open after every run.

The beta tool runner in the Anthropic TypeScript SDK drives the computer toolset (`computer_toolset_20260801`) for him. `MyDesktop` is his driver, a subclass of `BetaAbstractComputerToolset20260801`. `backend` is his connection to the desktop, and `confirm` is his function that approves each call. The driver instance goes straight into `tools`:

```ts
import Anthropic from '@anthropic-ai/sdk';
import { MyDesktop, confirm } from './my-desktop';

const desktop = new MyDesktop(backend, { confirm });
try {
  const runner = new Anthropic().beta.messages.toolRunner({
    model: 'claude-sonnet-5-6',
    max_tokens: 1024,
    tools: [desktop],
    messages: [{ role: 'user', content: 'Open the calculator and compute 17 * 23.' }],
  });
  for await (const message of runner) console.log(message);
} finally {
  await desktop.close();
}
```

The runner never closes the desktop, so that job falls to Marco. The `finally` block closes it even when the loop throws.